**SharedArrayBuffer in the Zoom Meeting SDK for Web**

SharedArrayBuffer is a browser feature that the zoom-meeting-sdk-web skill, from the partner-built Zoom plugin in Anthropic's knowledge-work-plugins repository, labels critical for HD in the Zoom Meeting SDK for Web. According to the skill, it enables four advanced features: 720p and 1080p video, gallery view, virtual backgrounds, and background noise suppression. Without it, the skill warns, HD features will be limited.